**Sources have to equal Uses. How does the lbo-model skill make them match?**

With a plug. According to Anthropic's lbo-model skill, when two sections of a leveraged buyout (LBO) model must be equal, as with Sources = Uses, one line item typically serves as the "plug", which is the balancing figure. The skill's instruction to Claude is to identify which item plays that role and to calculate it as the difference that brings the two sections into balance. Balancing sections are on the skill's list of common problem areas, the calculation patterns that it says frequently cause issues across LBO models and deserve special attention.